An engineering director is told that a support agent's network policy "passed the proof" and asks what she can honestly conclude from that.

In the openshell-policy quickstart of anthropics/claude-quickstarts, the proof compares an NVIDIA OpenShell sandbox policy with its ceiling, the signed limit on network access. A policy that proves inside its ceiling allows no binary, host, port, method or path that the ceiling does not allow, for the rule shapes the prover models.

The proof says nothing about query strings, headers, bodies or traffic after an upgrade, and nothing about what the agent did with a request that was allowed.

She should also ask who wrote each file. The proof compares two files, so it "is worth as much as the distance between their authors". A ceiling written by the person who writes the policy, or one equal to the policy, proves nothing.